**I haven't even installed Claude Code yet, and honestly I'm not sure how it differs from code completion. Will the hour-long intro webinar help with either of those?**

Both topics are on the agenda of Anthropic's webinar "Claude Code in an Hour: A Developer's Intro." On the comparison with code completion, it covers how Claude Code went from autocomplete to autonomous agent, and what that means for a developer's daily workflow. For setup, the session teaches how to get Claude Code installed and running in minutes. It also explains how to give Claude Code the right context from day one. The webinar is available on demand and is aimed at developers who are new to Claude Code.